**A multi-turn bug to avoid with compaction in Rust**

One mistake in a Rust conversation loop for the Claude API is to extract the reply's text, build a new turn from that string, and discard the response object. With compaction enabled (beta header `compact-2026-01-12`), this throws away the compaction blocks that arrived in the reply, because `message.text()` doesn't carry them. The whole reply belongs in the history, and `add_message()` puts it there:

```rust
params = params.add_message(message);
```

As with any conversation in this SDK, skip a reply that is empty, refused or cut off in a tool call.